**How often should my spent-token counter for `remaining` change?**

Once per history replacement. In the task budgets beta on the Claude API (header `task-budgets-2026-03-13`, supported on models such as `claude-opus-5-6`), `remaining` tells the server about spending it can no longer see because your code compacted those messages away. That quantity changes only when you compact, so update the figure then and hold it steady in between. Don't lower it on each request. Messages still in the history are counted by the server, and decrementing `remaining` while resending them under-reports the budget. The countdown then falls faster than it should, and a model such as `claude-opus-5-6` finishes earlier than the budget actually allows.